Raising the per-turn output cap from 16,384 to 64,000 tokens lifted one model's solve rate from roughly 20% to 77.4% on Anthropic's internal repository tasks. Doubling it again to 128,000 gave 78.2%, less than a point more. The low figure combines two runs, which scored 19.5% and 21.1%. These results belong to Claude Fable 5.2 at `high`, the effort level it defaults to on the Messages API.